Windsor Ecommerce is the connector included in Windsor.ai for E-commerce, a plugin listed in the Claude marketplace. According to the listing, it connects to `mcp.windsor.ai`. The plugin it belongs to lets users report on and update Shopify, Amazon Seller Central, WooCommerce, BigCommerce, Klaviyo and Google Merchant Center from Claude through Windsor.ai.